Five support tasks each have their own slash command in one Claude marketplace plugin. Self-service content from resolved cases comes from `/kb-article`, escalation briefs from `/escalate` and replies to customers from `/draft-response`. Finding answers in connected tools is the job of `/research`, and ticket categorization and routing belong to `/triage`. The plugin that provides all five is Customer Support.

```
/kb-article
/escalate
/draft-response
/research
/triage
```